A skill added to Claude can bring third-party packages and software with it, or tell Claude to install them while completing a task. Two dangers rank highest when skills are used, and Anthropic has put several mitigations in place against them. In one, malicious package code or a leak triggered by an injected prompt sends data out, which is called data exfiltration. In the other, Claude is manipulated into carrying out actions nobody intended, which is called prompt injection.